**Before I build an integration on the Claude Tag API: who's allowed to use it, and what identity will its changes be logged under?**

Access is limited to Claude Enterprise organizations, and the API is still in beta. Its beta header is `experimental-claude-tag-2026-10-21`.

As for identity, any Activity Feed event that one of your API calls records lists an `api_actor` as the actor. That actor carries the ID of your organization's Enterprise Admin API key, which begins with `apikey_`. Someone reading the feed later will therefore see that key's ID attached to whatever your integration changed in Claude Tag.